Ranking broken conversations by how much reasoning they lost requires a count for each one. On Claude models with preserved thinking, such as Claude Fable 5.1, the Claude API can drop replayed thinking blocks after an earlier part of the conversation is edited. The number of turns of reasoning that one conversation lost this way is `distinct_dropped_blocks`. It comes from the replay script `drop_block_probe.py`, which prints it for every conversation alongside the patterns seen and `first_break_turn`, the turn where the losses began.